A policy analyst has a folder of charts, process diagrams and dashboard screenshots to turn into a board memo and a deck. She asks whether the model behind a design tool matters when so much of her material is visual.

According to Nate Parrott, the Anthropic product designer who built Claude Design, it does. He says that the range and quality of work Claude Design can do grows as models get better at vision. In his article of July 24, 2026, he pointed to Claude Opus 5, which was then Anthropic's latest Opus-class model. He wrote that Claude Opus 5 was better than previous Opus models at reading charts, diagrams and screenshots. In his assessment, that made it powerful when paired with Claude Design for creating presentation-worthy decks and memos, the two things the analyst needs.